**Q: First time building on the Zoom Video SDK for Web. How does my app find out when people come and go, or when the connection drops?**

Through events. The SDK is event-driven, and the web reference in the partner-built Zoom plugin (anthropics/knowledge-work-plugins) says an app must listen for five of them with `client.on()`, where `client` is the object returned by `ZoomVideo.createClient()`:

- `user-added` fires when a participant joins.
- `user-removed` fires when a participant leaves.
- `user-updated` fires when a participant's state changes, such as mute or video.
- `peer-video-state-change` fires when another participant's video turns on or off.
- `connection-change` fires when the connection state changes.

For the last one, `payload.state` holds values such as 'Connected', 'Closed' or 'Reconnecting'.

```javascript
client.on('connection-change', (payload) => {
  // payload.state: 'Connected' | 'Closed' | 'Reconnecting' | etc
});
```